**Five misconceptions about Agent Skills on the Claude Messages API**

**"A skill is a function that my code implements."** An Agent Skill is a package of task-specific instructions and files, which Claude loads when the task calls for it. Anthropic ships pre-built ones, including `pptx`, `xlsx`, `pdf` and `docx`, for producing Office and PDF files.

**"I need Managed Agents to use skills."** The Messages API has its own route. Nothing in it calls `client.beta.agents`, and no `sessions` or `environments` are created. The route consists of the `container` parameter plus the code execution tool.

**"There must be a beta header somewhere."** No beta header is involved. The call is the ordinary `client.messages.create(...)`, and listing the available skills with `GET /v1/skills` needs no beta header either.

**"Listing the skill in `container` is sufficient."** Skills execute through code execution inside the container, so the request also has to carry the code execution tool. In Python, the two arguments appear side by side:

```python
container={"skills": [{"type": "anthropic", "skill_id": "docx", "version": "latest"}]},
tools=[{"type": "code_execution_20260521", "name": "code_execution"}],
```

**"I can send the skills list once and drop it afterward."** Both arguments are required on each request. The `skills` list is what selects the skills available in the execution container, and every entry for an Anthropic pre-built skill follows the shape `{"type": "anthropic", "skill_id": "<id>", "version": "latest"}`. A helper that builds requests for a report generator should therefore attach `container` and the code execution tool every time it is called.